**How can I tell in Terraform whether a skill is one of ours or came from Anthropic or somewhere else?**

Read `source.type` on the `anthropic_skill` data source in the Anthropic Terraform provider (`anthropics/anthropic`). The read-only `source` attribute is a nested object, and its `type` String says where the Skill comes from. It has four possible values. `"custom"` means the platform user authored the Skill and it is private to their workspace. `"anthropic"` marks a Skill published by Anthropic, which is shared and read-only. `"anthropic_example"` is an Anthropic-published sample Skill, and `"plugin"` is a Skill resolved from an installed plugin.

```hcl
data "anthropic_skill" "example" {
  skill_id = var.skill_id
}

output "skill_origin" {
  value = data.anthropic_skill.example.source.type
}
```